A work or school account, in the context of Claude's Microsoft 365 connector, is a Microsoft account that a company or school gives to a user. It is tied to a Microsoft Entra tenant. Connecting this type of account gives Claude access to four services: SharePoint, OneDrive, Outlook, and Teams. Users who are unsure whether their account qualifies should check with their IT administrator.